Before the intervention sections (6-7) of a protocol can be drafted, four files from earlier steps must be in place. Sections 1-5, written in Step 2, sit in `waypoints/02_protocol_foundation.md`. The research findings sit in `waypoints/01_clinical_research_summary.json`. The file `waypoints/intervention_metadata.json` needs the `protocol_template` field that Step 2 sets, and `waypoints/02_protocol_metadata.json` needs to show `step_2_status: "completed"`. These are the required files for Step 3 of the clinical-trial-protocol skill in Anthropic's anthropics/healthcare GitHub repository.